Adobe CX Enterprise Coworker is described on its Claude marketplace listing as a help to marketers in three respects. The listing claims that Coworker helps them expedite and automate workflows, accelerate decision-making, and turn ideas into action. It adds that this happens "without requiring deep product expertise."